**Security checks that can disappear after a customization**

A sign-in integration can lose security checks through a change that looks small. Picture an app that adds Sign in with Claude, a beta service, on top of an existing authentication library, and whose developer pastes in a hand-written POST to `https://auth.claude.com/v1/oauth/token` to redeem the authorization code. Checks that the library would otherwise perform might no longer run. The pitfall is replacing the library's token request with your own.